Over a weekend, Jun left Claude Code converting a large test suite on his claude.ai subscription, counting on it to resume after every usage limit reset. On Monday the job was unfinished and this notification was showing:

```text
Automatic continue stopped after repeated usage-limit hits
```

Automatic continue, the Claude Code feature (v2.1.234 or later) that waits out a usage limit and resumes the task, stops after three automatic continuations. Setting the job up as a `/goal` or a session-scoped scheduled task wouldn't have avoided this. Those also stop after three continuations when they run through several reset windows.

Jun runs `/rate-limit-options` to choose what to do next. The count starts over when he picks a wait from that menu or sends another prompt.